**Deleting one channel's Claude Tag data while keeping the channel**

An Owner can erase what Claude Tag stores for a single Slack channel and leave the channel untouched in Slack. The deletion takes the channel's memory, routines, and published artifacts, and every session and transcript recorded so far, with no exception for threads that are still underway. The control is on the channel's page in Claude Tag: open the **⋯** menu and choose **Remove this scope**.